**Q: Commands to get the Research Desk workshop app running locally?**

For Anthropic's Research Desk workshop on Claude Managed Agents, clone the cwc-workshops repository, change into the `research-desk` folder, install the dependencies, create your environment file and start the dev server:

```bash
git clone https://github.com/anthropics/cwc-workshops.git
cd cwc-workshops/research-desk
npm install
cp .env.example .env.local     # fill in ANTHROPIC_API_KEY and EDGAR_IDENTITY
npm run dev                    # http://localhost:3100
```

Before running `npm run dev`, fill in two values in `.env.local`. `ANTHROPIC_API_KEY` is an Anthropic API key with Managed Agents access. `EDGAR_IDENTITY` is the contact identity that the SEC's EDGAR system requires on automated requests, and any real email address works. The app is then served at http://localhost:3100. The workshop needs Node.js 22+.